**Q: I'm building something like the note-saving demo in the Claude Cookbook. What do the Pydantic classes look like, and why are there three?**

In the Claude Cookbook Pydantic tool use recipe (April 12, 2024, Python), two models validate the input Claude sends to the `save_note` tool, and a third describes the tool's result:

```python
from pydantic import BaseModel, EmailStr, Field

class Author(BaseModel):
    name: str
    email: EmailStr

class Note(BaseModel):
    note: str
    author: Author
    tags: list[str] | None = None
    priority: int = Field(ge=1, le=5, default=3)
    is_public: bool = False

class SaveNoteResponse(BaseModel):
    success: bool
    message: str
```

`Author` is nested inside `Note`. A note's tags are optional, its priority runs from 1 to 5 with a default of 3, and `is_public` defaults to False. `SaveNoteResponse` carries a success flag and a message after the note is saved.